A fetched PDF that would push a request beyond the PDF page or size limits fails on Claude Platform's web fetch tool, and so can a ZIP file or other content outside text, HTML, and PDF that won't fit in the context window. Those failures are reported as `content_too_large`. Format is a separate matter: text, HTML, and PDF are supported, and more types can be added without notice. For that reason, `unsupported_content_type`, the code for unsupported formats, is not a dependable way to block them.